Discernment, as Anthropic's Education Report "How people check Claude's work" uses the word, concerns the accuracy and relevance of an AI's outputs. The report ranks it among the most critical aspects of AI fluency. It matters more as Claude takes on bigger and more complex tasks, when a user starts asking how to know whether Claude is right. Studying discernment directly is difficult, because the checking can take place outside the AI tool itself.